**Reading the `usage` object on a fallback credit retry**

Fallback credit is a Claude Platform beta (header `fallback-credit-2026-07-01`) for retrying a refused request on a different model, known as the fallback model. The retry redeems a credit token from the refusal, and the result is visible in the retry response's `usage`.

| Field | What the credit does to it |
| --- | --- |
| `cache_creation_input_tokens` | Lower by the credited amount |
| `cache_read_input_tokens` | Higher by the same amount |
| `fallback_credit.status.reason` | Gives the cause when the token fails |

Because the first two fields move by equal amounts, their sum is unchanged. Consider a request that read 100,000 cached tokens on Claude Opus 5.5, was refused, and was retried on Claude Opus 4.8 with the same prompt count. As 5-minute cache writes at $6.25 per million, those tokens cost $0.625. Reported as cache reads at $0.50 per million, they cost $0.05. Both prices are in USD and belong to this example, since cache read prices vary by model.

A low `cache_creation_input_tokens` value doesn't mean that caching was skipped. The credit changes only the bill. The cache is still written, and the following turn on the fallback model can read it.

The size of the shift follows the fallback model's count of the prompt, up to the number of tokens that the refused request read from its cache. A shift of zero is possible on a redeemed token, for instance when the fallback model's cache already holds the prompt. Zero movement can also come from a best-effort retry, which succeeds at the normal price when the token fails. Logging `usage.fallback_credit.status.reason` shows the cause in that case.